**`always_ask`: default policy of the MCP toolset**

`always_ask` is the permission policy that an `mcp_toolset` uses by default in Claude Managed Agents (beta). Under it, user approval is required before each call to a tool from a Model Context Protocol (MCP) server. Setting `permission_policy` on MCP tools changes this behavior. Amazon Bedrock has a different default permission policy. The entry below sets no policy, so on the other platforms it uses `always_ask`:

```json
{ "type": "mcp_toolset", "mcp_server_name": "github" }
```